Gareth, a Slack admin at an engineering firm, spent time restricting the Claude app to a list of allowed users and to the company's verified domain. He worries that moving to the shared version means rebuilding those rules and reinstalling the app.

With Claude Tag, the existing Claude in Slack settings, allowed users and the verified-domain restriction, carry over. Usually no app-side action is needed. The exception is an install old enough to predate a permission Claude now uses. In that case, the reply to `@Claude connect` says so during pairing and includes an install link. A Slack admin such as Gareth clicks that link and approves the consent screen, which installs over the existing app. If the reply mentions no missing permission, he leaves the Slack app as it is.